A team that wants Claude Code Review to keep finding new issues while a pull request changes, and to resolve threads automatically once flagged problems are fixed, sets the repository's **Review runs** setting to **After every push**. A team that wants a review only at opening, reopening, or the moment a pull request is marked ready for review selects **Once after PR creation** instead. Drafts and fork pull requests get no automatic review with either choice.